**We're building on Claude Managed Agents. Since it's a beta, I assume CMEK skips it entirely?**

That assumption is wrong. Claude Managed Agents (beta) data is encrypted with your own key under customer-managed encryption keys (CMEK) on Claude Platform. The covered data includes:

- agent configurations
- environments
- webhooks
- sessions and their events
- memory stores (beta), along with their memories and memory versions
- dreams (research preview)

One Managed Agents item is an exception: vault credential values, such as OAuth tokens and client secrets, are encrypted with Anthropic's key instead of yours.